A travel-booking company is porting its Slack admin tool for Claude from Java to PHP, with a C# version planned. The developer copies the parameter names across unchanged and trips over a capital letter.

The Claude Tag API (beta, Claude Enterprise organizations only) uses snake_case names, and each of these SDKs spells them differently:

| API name | Java | PHP | C# and Go |
| --- | --- | --- | --- |
| `slack_workspace_id` | `slackWorkspaceId` | `slackWorkspaceID` | `SlackWorkspaceID` |
| `slack_channel_id` | `slackChannelId` | `slackChannelID` | `SlackChannelID` |
| `include_inherited` | `includeInherited` | `includeInherited` | `IncludeInherited` |
| `updated_at` | `updatedAt` | `updatedAt` | `UpdatedAt` |

The first two filter lists by Slack's own IDs, `include_inherited` belongs to Get Slack Channel, and `updated_at` is a channel field. Moving from Java to PHP changes only the two ID names, where `Id` becomes `ID`. The C# version also capitalizes the first letter of all four.